# Environments, connectors, and projects around a cloud scheduled task

A cloud scheduled task in Claude Code, known earlier as a routine, is a saved configuration that runs automatically in the cloud. It packages a prompt, one or more repositories, and a set of connectors. The feature is in research preview on Pro, Max, Ultra, Team, and Enterprise plans, and its behavior, limits, and API surface may change. Three neighboring Claude Code features come up whenever you set one up.

**MCP connectors** link Claude Code to services outside your repositories. Slack, Linear, and Google Drive are examples. Because the connector set is saved as part of the task, you choose those services when you configure it, alongside the prompt and the repositories.

**Cloud environments** define the setting in which a cloud session works. An environment holds three kinds of configuration: network access, environment variables, and setup scripts. To see which one a scheduled task uses, open the menu next to the task's name on its detail page, select **Edit**, and look at the cloud environment selector.

**Projects** cover a larger unit of work. A project is ongoing work that Claude coordinates across cloud sessions running in parallel. You can create a scheduled task from a project, and a task made that way is listed in the project's own **Scheduled tasks** view.

Each feature answers a different question:

* Which outside services are linked? MCP connectors.
* What network access, variables, and setup does the session get? The cloud environment.
* Where is continuing, multi-session work coordinated? A project.

For example, a weekly task that compares a repository with open Linear issues needs the Linear connector in its configuration. If it also depends on a setup script, that script goes in the cloud environment.